A Chatamatic comment-to-DM campaign works from a keyword. As the Chatamatic plugin's listing on the Claude marketplace describes it, when someone comments the keyword or sends it in a message, Chatamatic sends that person the campaign owner's link, freebie or lead magnet. "DM" stands for direct message, and a lead magnet is an item offered to attract prospective customers.